**Confirming the lesson, then pulling its materials**

Several OpenSciEd lessons can match one `find_curriculum_lessons` search. Before any materials are fetched, the teacher is shown each candidate's `fullOrdinalName` and `lessonName` and picks the intended one. Six things are then drawn from that lesson: routines or activity structures, foregrounded science and engineering practices (SEPs) and crosscutting concepts (CCCs), place in the unit storyline, investigative phenomenon or question, unit driving question, and anchoring phenomenon. They come from this Learning Commons Knowledge Graph call, which the `k12-lesson-differentiation` skill in anthropics/k12-teacher-skills instructs Claude to make:

```
find_materials_for_lesson(lessonIdentifier)
```